**User profiles in the Claude API**

A platform that builds on the Claude API usually serves many customers of its own. A *user profile* is the API's record of one such entity: either an end-user of the platform's product or a company to which the platform resells Claude access.

Profiles are created with the Create User Profile endpoint, `POST /v1/user_profiles`. The call registers one end customer and hands back the ID that the platform then sends on requests made for that customer. The endpoint accepts two optional headers, `anthropic-version` and `anthropic-workspace-id`.

The kind of relationship is recorded in the optional `access_type` body parameter. With `application`, the profile stands for an individual end-user of a product that the platform builds on the API, and new profiles get this value when nothing is sent. With `passthrough`, the profile identifies a company buying Claude access through the platform.

The response is a `UserProfile` object. Its `type` is always `user_profile`, its unique `id` begins with `uprof_`, and `created_at` gives the creation time as an RFC 3339 timestamp. An abridged response looks like this:

```json
{
  "type": "user_profile",
  "id": "uprof_...",
  "access_type": "application",
  "created_at": "2026-10-01T09:30:00Z"
}
```

The returned `access_type` is absent under the legacy `user-profiles-2026-03-24` beta header.

To attribute a request to the entity, the platform places the `id` in the `anthropic-user-profile-id` header. Three kinds of request can carry that header: Messages, Message Batches and token counting.